The canva-creator skill in Anthropic's small-business plugin checks the owner's HubSpot tier during its pre-flight. According to the skill, staging social posts in HubSpot requires Marketing Hub Professional. For an owner on HubSpot Starter or Free, the skill skips Stage 5, which is HubSpot staging, and exports a CSV instead. The skill refers to `reference/hubspot-staging.md` for that fallback.